**Code review: a Python loop over pending user profiles**

This function uses the Python `requests` library to call the Claude API's List User Profiles endpoint, `GET /v1/user_profiles`, and collect profiles whose `enforcement_status` is `pending`.

```python
import os, requests

URL = "https://api.anthropic.com/v1/user_profiles"
HEADERS = {
    "anthropic-version": "2026-10-21",
    "Authorization": f"Bearer {os.environ['ANTHROPIC_API_KEY']}",
}

def pending_profiles():
    params = {"enforcement_status[]": "pending", "limit": 250}
    while True:
        body = requests.get(URL, headers=HEADERS, params=params).json()
        yield from body["data"]
        if len(body["data"]) < params["limit"]:
            return
        params["page"] = body["next_page"]
```

**The page size is out of range.** `limit` is the maximum number of profiles in one response and runs from 1 to 100. Use 100, or drop it and accept the default of 20.

**The exit test loses results.** The loop treats a short page as the last one. With `enforcement_status[]` set, the service inspects a bounded number of profiles on each request, so a half-full or empty `data` array can arrive together with a cursor in `next_page`. Only `null` marks the end.

**Failures go unchecked.** A filtered request can fail with `overloaded_error` when some profile's enforcement actions are momentarily unreadable, so the status should be checked before the body is used.

```python
def pending_profiles():
    params = {"enforcement_status[]": "pending", "limit": 100}
    while True:
        response = requests.get(URL, headers=HEADERS, params=params)
        response.raise_for_status()
        body = response.json()
        yield from body["data"]
        if body["next_page"] is None:
            return
        params["page"] = body["next_page"]
```

The original's cursor handling was right and is kept: the first request omits `page`, and each later one reuses the previous `next_page`.